Some Zoom projects call for a bot that shows up as a participant in a real meeting. Others need that bot to capture the raw audio and video on its own, or to set off Zoom-managed cloud recording once it has joined. In the partner-built Zoom plugin in anthropics/knowledge-work-plugins, these are the cases assigned to the `meeting-sdk/linux` skill, which guides headless bot development on the Zoom Meeting SDK for Linux.